Every night, a script written by Kofi, a developer at a chain of veterinary clinics, makes sure that certain Slack channels have the right package of access for Claude. Most nights nothing has changed, and he wonders what happens when the script asks for a link that already exists.

The package is a Claude Tag Bundle, which holds Plugins, repositories, credentials and domains. Its link to a Slack channel or workspace is a Bundle Target, created through Attach Bundle in the beta Claude Tag API:

```
POST /v1/organizations/claude_tag/bundles/{bundle_id}/targets
```

When the Bundle is already attached to the channel or workspace in the request, the endpoint returns the existing Bundle Target. Kofi's script can therefore send the attach request without first checking the list of targets, and on an unchanged night it gets back the Bundle Target that was already there.